A single-cell dataset that would otherwise take three weeks is one kind of task suited to a Claude Science pilot. A CRISPR screen analysis is another, and so is a literature synthesis prepared ahead of a program review. What they have in common is that the value is obvious in the first session, which is the selection test for pilot work in Anthropic's Claude Science adoption roadmap.